Hundreds of millions of documents and more, all generated by users, sit on two platforms called Scribd and Slideshare. Both products belong to one multinational technology company whose focus is the written and spoken word: Scribd, Inc. The company is a Claude Platform customer, and the profile in Anthropic's case study describes it as a medium-sized North American business in the entertainment industry.